# What can be left out: defaults in the HashiCorp Vault settings

A self-hosted Claude Managed Agents server that uses `secret_store.type: hashicorp_vault` keeps its vault credentials in HashiCorp Vault. The settings below apply only under that type. They fall into three groups.

## Settings with a default

| Setting | Default | Meaning |
| --- | --- | --- |
| `secret_store.mount` | `secret` | Path of the KV version 2 secrets engine |
| `secret_store.kubernetes.mount_path` | `kubernetes` | Where Vault mounts the Kubernetes login method |
| `secret_store.kubernetes.service_account_token_file` | `/var/run/secrets/kubernetes.io/serviceaccount/token` | Service account token presented at each login |
| `secret_store.approle.mount_path` | `approle` | Where Vault mounts the AppRole login method |

Write one of these only when your setup differs from the default. Note that `mount` locates the secrets engine, while each `mount_path` locates a login method.

## Settings that must be written

Every Vault setup needs `secret_store.address` (`CMA_SECRET_STORE__ADDRESS`), the Vault server's `https://` URL, as well as `secret_store.prefix`. The rest depends on the single login method that you pick from `token_file`, `kubernetes`, and `approle`.

The `kubernetes` method requires `secret_store.kubernetes.role` (`CMA_SECRET_STORE__KUBERNETES__ROLE`), the Vault role that the server logs in as. Bind that role to the server's service account.

The `approle` method requires two settings. `secret_store.approle.role_id` (`CMA_SECRET_STORE__APPROLE__ROLE_ID`) holds the ID of the AppRole role itself. `secret_store.approle.secret_id_file` holds a path, and the file at that path contains the role's `secret_id`.

## Optional settings with no default

`secret_store.namespace` is the Vault Enterprise namespace that holds the mount and the login method. `secret_store.ca_cert_file` is the path of a PEM file with the certificate authority that signed Vault's certificate.

A short AppRole block that relies on both mount defaults:

```yaml
secret_store:
  type: hashicorp_vault
  prefix: agents/
  address: https://vault.example.com
  approle:
    role_id: example-role-id
    secret_id_file: /etc/cma/secret-id
```